**Two sets of DeepResearch Bench II scores for the same Claude model. Why?**

Opus 5.5 shows up with both 59.6% and 54.6%, and I'm confused.

**Answer:** The first covers the 44 tasks that every setting answered and the judge fully graded. The second covers all 50 tasks in Anthropic's November 3, 2026, subset, with refused or stopped attempts scored as 0. On that basis the larger models lost their lead: Claude Sonnet 5.5 at `high` effort scored 56.8%, Claude Opus 5.5 at `medium` 54.6%, and Claude Fable 5.1 54.7%, 56.6%, and 57.0% at `low`, `medium`, and `high`. Measured against Sonnet 5.5, Opus 5.5 differed by -2.2 points (95% interval -7.6 to 3.2) and Fable 5.1 at `high` by 0.2 (-5.5 to 5.9). Both intervals include zero.